`cache_control`, when used to cache a Claude API system prompt manually, is the third property of a block in the `system` array, a sibling of `type: "text"` and `text`. Its value is an object of its own. An explicit time-to-live, `ttl`, belongs one level deeper, inside that object next to `type: "ephemeral"`. The TypeScript nesting is:

```typescript
system: [
  {
    type: "text",
    text: "You are an expert on this large document...",
    cache_control: { type: "ephemeral", ttl: "1h" },
  },
],
```

Leaving `ttl` out gives the 5-minute default.